Different reasons for a missing Microsoft Purview label get different values in the Compliance API's label beta for Claude Enterprise. A file larger than 30 MiB, or a read that never finished, yields `not_checked`. An image, being a kind of file that Anthropic doesn't read labels from, yields `not_applicable`. An Office file that is password-protected, damaged, or in an older format can yield `unreadable`. If a client meets a value that is none of those and is not `found`, it should handle it the way it handles `not_checked`. All of these values appear in `purview_sensitivity_labels.type`.